Getting the wrong kind of presentation from Claude can be corrected in either direction. To end up with a PowerPoint file when a deck opened in Claude, name "a .pptx" in your request or use Download on the open deck. To end up with something you can edit in Claude when a PowerPoint file arrived, say "Make this a Slides deck," which asks for Claude Slides. If nothing changes, confirm that Artifacts > Make something new lets you start a deck.